**`inference_data_privacy.human_review`**

`human_review` sets whether Anthropic's human review applies to a Workspace. It is a sub-field of `inference_data_privacy` in the Claude API's beta Create Workspace endpoint (`POST /v1/organizations/workspaces`), which needs `efs-2026-10-01` in the `anthropic-beta` header for this parameter. The value is an object whose `type` is `"enabled"` or `"disabled"`. When omitted it is `enabled`, it cannot be null, and `disabled` needs Anthropic's approval.

```json
{
  "name": "Production",
  "inference_data_privacy": {
    "human_review": {"type": "enabled"}
  }
}
```